A woodworking app turns furniture sketches into cut lists. Its developer is designing a slider labelled "reasoning allowance" that would pass Claude Opus 5 an exact token count, copying an idea from an old tutorial.

That tutorial describes extended thinking, the manual `budget_tokens` mode on earlier models. Claude Opus 5 (`claude-opus-5`) has a different thinking mode, called adaptive thinking: the model itself decides how much to think. The developer's control is the effort parameter, which steers that decision instead of fixing a number of tokens.

On the Claude API, effort defaults to `high` for Claude Opus 5, so requests that leave it out run at `high`. The slider should therefore be redesigned to set effort, leaving Claude Opus 5 to judge how much thought a birdhouse or a dovetailed cabinet needs. Defaults vary by model; Claude Opus 5.6, for example, defaults to `medium`.